**Can `message_start` arrive more than once in a long reply?**

*I reset my per-response state whenever I see `message_start` on a Claude API stream in Python. If Claude writes some text and then calls a tool, will a second one wipe my state halfway through?*

No. A Claude API stream sends `message_start` exactly once, at the beginning, and it carries the message metadata. Its counterpart, `message_stop`, also fires exactly once, at the end, to mark the message as complete. Text and tool calls within the reply are separate content blocks with their own `content_block_*` events, so they don't repeat `message_start`.

```python
for event in client.messages.create(
    model="claude-opus-5-6",
    max_tokens=64000,
    messages=[{"role": "user", "content": "Write a story"}],
    stream=True,
):
    if event.type == "message_start":
        print("reset state")
    elif event.type == "message_stop":
        print("message complete")
```